**If I have a `TelemetryDestinationWorkspace` object from the Claude API, does that prove the destination is covering that workspace?**

Not without knowing the list's mode. In the Claude API, a `TelemetryDestinationWorkspace` object only says that a workspace is on a telemetry destination's workspace list. Its meaning flips with the mode:

- Under `include`, the destination covers the workspace named in the entry.
- Under `exclude`, the destination covers every workspace except the one named in the entry.

The object's fields are `type`, `created_at`, `telemetry_destination_id` and `workspace_id`, and none of them tells you which mode applies. An entry for `wrkspc_...` could therefore mean "covered" or "left out", so read it alongside the destination's own `include` or `exclude` setting.